**Do I have to pick between a Claude project and a Skill, or can they work together?**

You can use both, because the two features in the Claude apps complement each other. A project is a knowledge hub that holds reference materials such as specs, meeting notes and research documents. A Skill is a folder of instructions, scripts and resources that teaches Claude to complete a task in a repeatable way. The project supplies the *what*, meaning the information, and the Skill supplies the *how*, meaning the process. Keep your background material in the project and your steps in the Skill. Skills are available on all plans, provided that Code execution and file creation is enabled.